**Two choices after Claude finishes a customization**

Lucía, a mobile developer, asked Claude for a Claude Code customization and plans several rounds of tweaks. A question has appeared asking whether to turn on the mods Claude writes in this session, and she wants to know what each answer commits her to.

A mod is a Claude Code plugin whose code runs on events (v2.1.287 or later). The answers work like this:

* **Turn them on** enables hot reloading. The mods load when the turn ends and reload after each turn that changes their code. The answer lasts for the session, including after she resumes it.
* **Not now** only postpones loading. The mods load without asking the next time that session starts.

For repeated tweaks, **Turn them on** suits Lucía. To keep a mod from loading on resume, she deletes its directory.